**Q: How does Claude Platform let me opt in to something experimental, such as having one model advise another?**

Through beta headers. Claude Platform uses them to give developers access to experimental features and new model capabilities before those become part of the standard API.

What you describe is the advisor tool, in which a faster executor model consults a higher-intelligence advisor model partway through generating a response. It is in beta, and its required header is `advisor-tool-2026-03-01`, listed against the Messages API. Send that header with a Messages API request whose `tools` include a tool of type `advisor_20260301`. The advisor tool is available in beta on the Claude API, Claude Platform on AWS and Claude Models on Google Cloud (Anthropic managed).